Reports, spreadsheets and presentations take several steps to produce, and an individual may prefer to delegate that kind of job and let it continue. Handing off such work while Claude carries on in the background is a benefit of the Claude Max plan, where Anthropic lists it as support for longer, multi-step tasks.